**Q: Which transports does the Claude MCP connector accept? Someone told me it's SSE only.**

SSE is one of two. The MCP connector (beta), which links the Claude Messages API to remote Model Context Protocol (MCP) servers, works with both the Streamable HTTP transport and the SSE transport.

Whichever you pick, the server must be publicly exposed through HTTP, and the `url` that you put in its `mcp_servers` entry must start with `https://`. The transport that is left out is STDIO: a local STDIO server cannot be connected directly. A server that already speaks Streamable HTTP at a public address therefore meets the transport requirement and does not have to switch to SSE.